**Buying access and finding the way back**

A developer building a recipe-planning app wants to pay for Claude through Google Cloud. She doesn't know where the purchase happens, and she expects to lose track of the management page once she closes the tab.

The purchase for Claude Models on Google Cloud (Anthropic managed), the Claude API run by Anthropic, takes place in Google Cloud Marketplace at `https://console.cloud.google.com/marketplace`. She finds the **Claude Models on Google Cloud (Anthropic managed)** listing, clicks **Subscribe**, and completes the purchase flow. Going back to the listing and clicking **Manage on Console** then opens the Claude page in the Google Cloud console.

Later visits don't need the Marketplace listing. She can open the Claude page directly at `https://console.cloud.google.com/agent-platform/claude-platform`, select her project, and then select **Anthropic managed**.